The founder of a catering business handles vendor contracts herself but keeps an outside lawyer she can call. Setting up the commercial-legal plugin from anthropics/claude-for-legal, she reaches Part 0 of its cold-start interview, which asks who will be using the plugin day to day. There are three options:

1. A lawyer or legal professional: an attorney, a paralegal, or legal ops working under attorney oversight.
2. A non-lawyer with attorney access: a founder, business lead, contracts manager, or someone in HR or procurement who has an in-house or outside attorney to consult.
3. A non-lawyer without regular attorney access, who is handling this alone.

Her situation fits option 2. The interview explains that the Part 0 questions shape how the plugin works, not what it can do.